Translating a trademark into another language does not make it a different mark when confusion is assessed in the EU, and a mark that sounds the same in another script can also conflict. The first point is attributed to the EU's foreign-equivalents doctrine; the second, phonetic equivalence across scripts, is described as a recognized conflict basis. Both are claims made by `/ip-legal:clearance`, the first-pass trademark clearance skill in the ip-legal plugin of Anthropic's claude-for-legal repository.